`PYTEST_DISABLE_PLUGIN_AUTOLOAD` is an environment variable that the `verify` skill in Anthropic's claude-quickstarts computer-use-demo flags as a gotcha. If it is set in the shell, `pytest` silently skips every async test. The skill offers two remedies: run `pytest` with `-p pytest_asyncio`, or unset the variable.

```sh
pytest -p pytest_asyncio
```